Whether hitting the server's time limit yields an error or a successful HTTP status depends on a beta option in the Claude API. With the option on, and apart from some exceptions, the request does not end in a `timeout_error`. It returns status 200, and its `stop_reason` is `"server_timeout"`. Developers whose requests can run up to that limit enable it, and its name is Resumable Messages.